**Q: I'm new to Claude and on Pro. I made a little quiz in a chat and want to send it to friends. It has a "Publish" button. What do I do?**

A "Publish" button means the quiz is a legacy artifact, and the steps are the same on Free, Pro, Max, and Ultra plans. Open the artifact, click "Publish," then copy the public link and send it to your friends.

Publishing also adds the artifact to Artifacts or your library at claude.ai/artifacts, so you can find it later without going back to the original chat. Keep in mind that if you unpublish it afterward, you can't publish the same artifact again.